**`=== UNDERWRITING MANUAL ===` and `=== END MANUAL ===` delimiters**

These two marker lines enclose the policy manual inside the unoptimized system prompt of the claims agent in the Claude Cookbook's Cost Optimization guide. The prompt opens with the role and the instructions, and the full manual follows inline between the delimiters. In this abbreviated Python version, `POLICY_MANUAL` is a string containing the entire manual, and most of the instructions are left out.

```python
SYSTEM_PROMPT = (
    "You are a Senior Adjuster in Acme Insurance's auto claims unit; your payment "
    "and denial authority is set out in Section 6 of the underwriting manual below.\n\n"
    "=== UNDERWRITING MANUAL ===\n"
    f"{POLICY_MANUAL}\n"
    "=== END MANUAL ==="
)
```